**Q: My understanding is that Anthropic's small-business plugin can say which office someone works from but won't print where they live. Have I got that right?**

Yes. The plugin's shared rules on personal data, in `small-business/shared/personal-data.md` in the anthropics/knowledge-work-plugins repository, say that the home addresses of employees and contractors are never reproduced in any output, and they add that "A work location is fine." Dates of birth are on the same never-reproduced list. A staff summary produced by one of the plugin's skills could therefore show each person's work location, but it would leave out home addresses and dates of birth even when a connected payroll system returned them.